**Upgrading our MCP tunnel stack. Can I keep the images I built for our forward proxy last time?**

Only if they were built on the same release that you're verifying now. When images for a forward proxy were built on a different release of the Claude Enterprise MCP tunnel stack, you have to build them again on the release being verified.

For an upgrade, take the new chart version and the three digests from the MCP tunnel releases page and check the Helm chart, `tunnel-gateway`, and `tunnel-client` with cosign 3 or later. Then compare that release with the one your forward proxy images came from. If the two differ, rebuild on the new one. This step concerns only images that you built for a forward proxy.